**Every week I paste the same long release instructions into Claude Code Desktop. Is there a better way to handle something this repetitive?**

Yes, skills exist for this. In Claude Code Desktop, meaning the Code tab of the Claude desktop app, a skill is a reusable prompt that you can invoke whenever you need it. Skills suit repeatable tasks, and typical examples are a code review checklist or a set of deployment steps. Your weekly release instructions fit the same pattern.

To see which skills you have available, type `/` or click **+** → **Slash commands**. That list shows custom skills and plugin skills alongside the built-in commands, so you can call up the prompt instead of pasting it again.